A business owner without a site could open a chat with "Help me create a website for my business." For a blog or portfolio, the suggested opener is "Turn my idea into a blog or portfolio website." Someone whose site is already built could say "Help me improve my existing WordPress site." These three starter prompts are the examples offered on the Claude marketplace page for the WordPress plugin.